Green, red and blue tell diff lines apart in a diff review playground. In light mode, `+` lines (`addition`) put #1a7f37 text on #dafbe1, `-` lines (`deletion`) put #cf222e on #ffebe9, and `@@` lines (`hunk-header`) put #0969da on #ddf4ff. In dark mode, additions use #7ee787 on rgba(46,160,67,0.15) and deletions use #f85149 on rgba(248,81,73,0.15). Unchanged `context` lines begin with a space and keep default text over a transparent background. This scheme is the line type styling of the diff review template, which belongs to the playground skill in anthropics/claude-plugins-official.